# Choosing a load shape in the MCP Inspector CLI

A `--load` run against an MCP server can apply traffic in several shapes. Three questions narrow the choice.

**One level or several?** A single concurrency or rate shows behavior at that load only. To locate the point where latency or errors start rising, use `--load-steps` or `--load-ramp`, which run consecutive stages at rising levels in one run and report a row per stage.

**What should a stage's level control?** `--load-step-by` decides.

| Value | A level is | Refused flag |
| - | - | - |
| `concurrency` (default) | Calls in flight | `--load-concurrency` |
| `rate` | Calls started per second over a fixed pool of `--load-concurrency` workers | `--load-rate` |

**What should happen when the server can't keep up with a rate?** A rate defines a grid of start times, called slots. By default `--load-rate` is closed-loop, and a slot that finds no free worker is dropped. A slow server then receives fewer requests, and its latency looks healthier than its users would experience.

Choose `--load-open-loop` when queueing should show in the numbers. It treats the grid as the arrival schedule. A slot that comes due while all workers are busy waits and starts as soon as one is free. The call is timed from its scheduled start, so the wait appears in `latencyMs`. Calls in flight are still capped by `--load-concurrency`. Slots that are still waiting when the window closes are counted in `droppedSlots`, and the summary includes `"openLoop": true`.

Open loop needs a rate to work from: either `--load-rate` or `--load-step-by rate`. With the second, every stage runs open loop.